Priya's test suite prints about 80,000 characters on a successful run. In Claude Code she has been splitting it into small batches, because a full run leaves Claude with only a short preview and the path of a saved file.

The cause is the default inline limit: Claude receives up to 30,000 characters of a successful Bash or PowerShell command's output, and Claude Code moves longer output to a file. For a verbose build or a full test-suite log that routinely overflows, raising `bashOutputMaxChars` lets Claude read the output without opening that file.

```json
{
  "bashOutputMaxChars": 100000
}
```

Any settings file accepts it, such as her `~/.claude/settings.json`. It needs Claude Code v2.1.261 or later, values are clamped to between `4000` and `128000`, and setting it makes Claude Code ignore `BASH_MAX_OUTPUT_LENGTH`.